Three evenings went into proxy settings and buffer sizes for a woodworking cut-list planner. Its developer had noticed that Claude's account of how it laid out the boards appeared as a lump of text, then nothing for a while, then another lump, and blamed the hosting setup.

Uneven delivery is expected when streaming thinking summaries from the Claude API, the feature enabled by setting `display` to `"summarized"` in `thinking`. Claude's thinking can arrive in large chunks with pauses between them. A Python SDK loop that prints every `thinking_delta` immediately still shows those bursts, even when it flushes output:

```python
print(delta.thinking, end="", flush=True)
```

The planner's interface should therefore tolerate gaps while the summary streams. One more delay depends on the model: Claude Opus 5.6 and Claude Sonnet 5.6 send the summary after the reasoning ends, so it prints following a pause. Thinking titles can show status during that pause.